**When the plugin-settings skill should be used**

The `plugin-settings` skill in Anthropic's plugin-dev toolkit for Claude Code carries a description that states when it applies. It should be used when a user asks about "plugin settings", "store plugin configuration", "user-configurable plugin", ".local.md files", "plugin state files", "read YAML frontmatter" or "per-project plugin settings". The description adds one broader case: the user wants to make plugin behavior configurable.